**Message Batches, Claude API: where does `prefix_mismatch_behavior` go? Top level of the item?**

It sits deeper than that. The `block_binding` object belongs in the item's `params.thinking`, which makes the full path `params.thinking.block_binding.prefix_mismatch_behavior`. The relevant part of an item looks like this:

```json
{
  "params": {
    "thinking": {
      "type": "adaptive",
      "block_binding": {
        "prefix_mismatch_behavior": "error"
      }
    }
  }
}
```

The setting decides what happens when a thinking block fails the prefix check, meaning that content before the block changed after Claude produced it. With `"error"`, such an item resolves as `errored`. An item with no value never gets the 400 error "The block is bound to a different conversation": the API drops the invalid blocks or, on some models, can let them through.